**Moving to a single-workspace channel after a guest-check refusal**

Switching to a Slack channel owned by one workspace resolves the case where Claude Tag declines because it can't verify a shared channel's membership and names no workspace that lacks the Claude app. That refusal says the channel is "shared across multiple workspaces" and that Claude can't verify whether guests are present. Choose the new channel carefully: one created at the Enterprise Grid organization level counts as shared across workspaces even when it shows up in only one workspace's sidebar.